Threshold compaction on Microsoft Foundry (hosted on Azure) is a beta reached through the Messages API. When a conversation's input tokens hit the configured trigger, the API writes a summary of the older context partway through the request. On the Azure-hosted option the model list is short, with just seven entries: Claude Opus 5.5, Claude Opus 5, Claude Opus 4.8, Claude Sonnet 5.6, Claude Sonnet 5.5, Claude Sonnet 5 and Claude Haiku 5.5.